**Q: I've measured preserved-thinking drops on my Claude API app. Which number is my baseline, and how do I trace a break back to my code?**

Your baseline is the share of conversations that have a first break: a turn where a model with preserved thinking, such as Claude Fable 5.2, first lost a thinking block because something earlier was edited.

For tracing, compare each conversation's first-break turn against your harness code. Log a client-side digest per request of the three parts a thinking block is bound to: a hash of the canonical `system`, of the name-keyed `tools`, and of `messages` up to each replayed thinking block. The request where the digest changed is the request after the edit, which shows when your code rewrote something already sent.